A dog-grooming salon's chat assistant shows a small appointment card while Claude Opus 5.6 prepares a booking call with pet name, service and time. The developer wrote the card to fill row by row, yet on some calls it stays blank and then completes in one jump.

The booking function uses strict tool use (`strict: true` on the tool), which guarantees schema validation on tool names and inputs in the Claude API. When such a call is streamed, its inputs can be delivered in either of two ways: one parameter at a time, or all at once at the end of the call.

The card's code therefore has to handle both, updating rows as parameters come in and showing a waiting state when none have arrived. Before booking the slot, it checks the stop reason in the `message_delta` event.